**No compaction beta for us yet, and we're keeping our rolling truncation. What do we do with the thinking in the turns that survive?**

Measure the drops, then pick one of two options: send `drop_block` from the swap onward, or strip the thinking from the turns you keep. On Claude API models with preserved thinking, such as Claude Mythos 5.2, a thinking block must match the conversation before it. Rolling truncation, a pinned document rewritten every turn, tail-kept compaction and background compaction are Tier 3 (recurring) causes with no append-only client-side form without the `compact-2026-09-04` beta. Note that `drop_block` loses that reasoning silently. Dropped blocks aren't billed, but re-creating the reasoning can increase output tokens.